`evaluation` is absent from a Claude Managed Agents tool-use event in two cases. The first is a call to a tool that isn't enabled in the session: the server denies it without evaluating any policy, so the event has `evaluated_permission: "deny"` and no policy to name. The second is an event recorded before the field existed. Outside these cases, the object's `type` names the permission policy that produced the call's outcome.